**Q: My MCP App opens beside the chat on my big monitor, but a teammate with a small browser window sees it inline. We use the same server with `preferredDisplayMode` set. What differs?**

Most likely the side panel can't open for your teammate. A view with `preferredDisplayMode` set to `fullscreen` stays in the conversation whenever Claude's side panel, the area next to the conversation on the web and in Claude Desktop, can't open. A narrow window is one reason. Another is that the panel isn't available in that conversation, since not every organization or conversation has it.

Ask your teammate to try again with a wider window. Keep the app working without the side panel as well, because some of your users won't have one.